**How log-leave computes the first deadline**

The log-leave skill in Anthropic's employment-legal plugin works out a leave's first upcoming deadline from the information the user provides, using three rules:

- Designation notice not yet sent: the deadline is 5 business days from the leave start.
- Medical certification requested but not received: the deadline is 15 days from the request date.
- Both sent and received: the next deadline is at 75% exhaustion.

Like every output of the plugin, the result is a draft for attorney review, not a legal conclusion.